Postman is a medium-sized software company in North America whose product is used to build, test, and manage APIs. Anthropic's customer case study on Postman reports that more than 40 million developers and 500,000 organizations use it, and that its users include 98% of the Fortune 500. The case study lists the Claude Platform as the Anthropic product Postman uses and names AWS as the partner.